An escape-room franchise wants a note sent to the affected Slack channel whenever Claude's settings there change. The developer has the change events, but each one points to a value starting with `cagt_`, which Slack does not use.

That value is the agent ID, which Claude Tag events in the Activity Feed use for a channel or workspace. No response of the Claude Tag API (beta, Claude Enterprise organizations only) contains it, so the match has to come from the feed. The `ccr_agent_slack_binding_created` event holds the agent ID in `agent_id` beside Slack's own IDs in `slack_team_id` and `slack_channel_id`. For a workspace, `slack_channel_id` is empty.

The developer builds a lookup table from those events and handles misses. The mapping exists only if the feed recorded the binding event, and nothing is recorded while the Compliance API is off.